**Our release policy bans beta features in production. Can a Claude app on Google Cloud still look things up online and work with code?**

Yes. On Claude Models on Google Cloud (Anthropic managed), none of the following carries a beta label. For the web, there is the web search tool and the web fetch tool, each with dynamic filtering, plus web domain restrictions. For code and files, there is the code execution tool, the bash tool, and the text editor tool. All of these are Messages API features on this offering, which Anthropic runs and you reach through your Google Cloud project. Model support is a separate matter, so check the **Availability** section of each tool's page for the model you plan to use.